`AnthropicGoogleCloud` is the client class exported by `@anthropic-ai/google-cloud-sdk`, the TypeScript SDK for Claude Models on Google Cloud (Anthropic managed). In basic usage it is constructed with a GCP `project` id and a `workspaceId`. Its `messages.create` method takes a model, a `max_tokens` value and a list of messages, and the reply is found in `message.content`.

```ts
import { AnthropicGoogleCloud } from '@anthropic-ai/google-cloud-sdk';

const client = new AnthropicGoogleCloud({
  project: 'my-gcp-project',
  workspaceId: 'wrkspc_...',
});

const message = await client.messages.create({
  model: 'claude-haiku-5-5',
  max_tokens: 1024,
  messages: [{ role: 'user', content: 'Hello, Claude!' }],
});

console.log(message.content);
```